Ex Parte's connector for Claude, aimed at Ex Parte Enterprise users who research U.S. patent litigation, provides interactive case cards and firm cards. According to the marketplace listing, these cards keep records and sources together. The connector also has a bookmark permission, which is optional and lets a user save useful items.